A field ecologist turned lab scientist feels uneasy about scoring her own project's importance, since it seems like self-promotion. The Optimization Function Selection skill in Anthropic's bio-research plugin, which helps scientists define how their project should be evaluated, closes with a reminder that speaks to this discomfort: "Impact assessment isn't about ego—it's about ensuring work matters in the way the scientist wants it to matter." The skill's deliverable reflects that purpose. The 2-page Impact Assessment Document that Claude should produce includes a value system alignment part, which records what drives the scientist (discovery, enabling, problem-solving or building), what would make the work worthwhile, whose opinion matters and why, and how the project aligns with those values. She can fill in those items alongside her axis scores.